The following line is what a script sees after Claude Code successfully removes a plugin marketplace called `your-marketplace`:

```json
{"command":"marketplace-remove","outcome":"ok","marketplace":"your-marketplace","message":"Successfully removed marketplace: your-marketplace"}
```

Its four fields record the operation as `marketplace-remove`, the result as `ok`, the marketplace's name, and a sentence meant for people to read. The shell command that produces it, as the final line of stdout, is `claude plugin marketplace remove your-marketplace --json`.